**Q: Does the Zoom plugin's Linux material sketch out an AI assistant that analyzes a meeting live? What are the moving parts?**

It does. Scenario 3 of the Zoom plugin's Meeting SDK Linux high-level scenarios guide is an AI Meeting Assistant, aimed at real-time meeting analysis covering sentiment, action items and summaries. The architecture has four stages in sequence. A real-time audio stream feeds transcription, for which the guide names AssemblyAI and attaches speaker diarization (labeling who is talking). The transcript then goes to AI analysis, where the guide names Anthropic and attaches sentiment analysis. The last stage is the set of identified actions, along with a generated summary.